**Q: Auto mode's classifier vets every tool call, so I can drop my hooks when I use Code Mode, right?**

Keep them. In Code Mode, the experimental Claude Code feature where Claude writes JavaScript to make tool calls, auto mode's classifier reviews each piece of code before it runs. It does not review each tool call. It also can't see values computed at run time: if the code takes a file path from search output and then edits that file, the classifier never sees the path. For any call you must control, keep a permission rule or a `PreToolUse` hook.

Auto mode can still prompt you for some calls. One example is calls in code that you approved yourself after the classifier blocked it repeatedly.